**Q: Am I right that `k12-lesson-plan-creation` asks more of eighth graders than of sixth and seventh graders in the written science explanation?**

Yes. All three grades share the 10-minute Claim-Evidence-Reasoning Explanation phase in the grades 6–8 structure, where students produce a written evidence-based explanation. The science reference of Anthropic's skill then distinguishes by grade. Grades 6–7 write in Claim-Evidence-Reasoning format. Grade 8 introduces competing explanations, and students must address and rebut an alternative explanation in their writing. An eighth grader who argues only for one explanation has left out that required rebuttal.